**My tool calls carry big arguments, like whole file bodies passed to a write tool. Can context editing drop those as well as the outputs?**

Yes, with one setting. On the Claude API, the `clear_tool_uses_20250919` strategy clears only tool results by default, so the tool calls, meaning the tool use parameters that Claude sent, remain in context. Set `clear_tool_inputs` to `true` and the strategy clears both the tool results and the tool calls. For an agent whose inputs are as bulky as your file bodies, that option targets the content the default leaves behind. Context editing is in beta, so the request must include the `context-management-2025-06-27` header.